**Q: How do I pick up an earlier conversation that was saved to Redis with the Claude Agent SDK for Python?**

Pass both the store and the earlier session's ID in `ClaudeAgentOptions`. The `session_store` option takes a `SessionStore`, the SDK's interface for transcript backends, and `resume` names the session to continue. With your copy of the reference `RedisSessionStore` adapter, it looks like this:

```python
import redis.asyncio as redis
from claude_agent_sdk import ClaudeAgentOptions, query

from redis_session_store import RedisSessionStore

store = RedisSessionStore(
    client=redis.Redis(host="localhost", port=6379, decode_responses=True),
    prefix="transcripts",
)

async for message in query(
    prompt="Continue where we left off",
    options=ClaudeAgentOptions(
        session_store=store,
        resume="previous-session-id",
    ),
):
    ...
```

Replace `"previous-session-id"` with the real ID. The client must have `decode_responses=True`, since the adapter expects `str` values from Redis.